**What do the long tag key action names in the Compliance API mean?**

*`archived` I get. The others on `claude_project_tag_key_updated` are less obvious to me.*

Four of them report a settings change on a tag key for Claude projects, such as a cost code:

- `prompt_on_new_projects_updated`: the setting for asking for a value on new projects changed.
- `allow_on_chats_and_sessions_updated`: the setting for allowing the key on chats and sessions changed.
- `require_on_chats_and_sessions_updated`: the setting for requiring the key on chats and sessions changed.
- `allowed_values_changed`: the key was switched between accepting any value and accepting only values from its list.

The action names the setting without giving the direction. The new state sits in `prompt_on_new_projects`, `allow_on_chats_and_sessions`, `require_on_chats_and_sessions` or `allowed_values_type`, respectively.